**Managing an environment's work items in the Claude API**

Retrieving a single work item, listing all of them, polling for work, acknowledging it, recording a heartbeat, stopping it, updating its metadata and reading queue statistics are eight separate operations in the Claude API. All eight are addressed below `/v1/environments/{environment_id}/work`. The API reference collects them under the heading Work, inside its beta Environments section, with the names Get Work Item, List Work Items, Poll for Work, Acknowledge Work, Record Heartbeat, Stop Work, Update Work Item and Get Queue Statistics.